The MCP Tool Annotations Interest Group collects real-world use cases from server authors, client authors and host applications, so that annotation decisions in the Model Context Protocol (MCP) rest on practical needs. It also produces problem statements and recommendations. These are addressed to Working Groups or to the authors of SEPs (proposals to change the specification), and they cover annotation design, coherence and prioritization.